**Claude keeps pushing fixes to my PR after `/ship`. How do I end that, and can I see what it's allowed to do?**

That ongoing work is called a watch. In Claude Code, `/ship stop` or `/steward stop` ends it; type it in the session that runs the watch. If Claude is working at that moment, the watch ends when the current turn does, so anything Claude pushes or posts in that turn still reaches the pull request. Press `Esc` to stop the turn too.

To see what Claude may do during a watch and what limits it, type `/ship terms` or `/steward terms`. Do it while the watch runs to see the terms for your code host.